**Where does the official MCP Registry run, and who keeps it up?**

*Hostname for the official MCP registry? And whose job is it when it goes down?*

The official Model Context Protocol (MCP) Registry is hosted at `registry.modelcontextprotocol.io`. Responsibility for that service sits with the MCP Registry Working Group, whose charter covers the operation, reliability, and evolution of the hosted registry. Uptime, monitoring, and incident response are all named as part of that job, so handling an outage is in the group's scope. Among its success criteria, the charter lists registry uptime of at least 99.9% with automated monitoring and alerting. In the charter as last updated on 2026-07-30, the work item for uptime and monitoring automation was Planned, with a Q2 2026 target.